Kwame, an IT administrator at a publishing house, has a script that switches the company's paused Claude API keys back on after each quarterly cleanup. This time the list includes one of the organization's Admin API keys, which was disabled along with the rest, and he wonders whether the script can handle it too.

It can't. His script calls the Enable API Key endpoint of the Claude API's beta organization API, `POST /v1/organizations/api_keys/{api_key_id}/enable`, and that endpoint is not the route for this kind of key. A disabled Admin API key can be turned back on only in the Console.

Kwame should take the Admin API key out of the script's list and re-enable it in the Console. The other disabled keys can go through the endpoint, while any archived or expired keys can't be turned back on at all.